Reusing the existing name seems tidy to a platform engineer at a crowdfunding site. The cluster already holds an early trial install linking Claude to the campaign dashboard, and he plans to pipe the newer templates onto it, expecting the tooling to object if anything conflicts.

With MCP tunnels in Claude Enterprise, it may not object. Helm chart 3 must not be deployed over a research preview install of chart 2. Under Argo CD, or when `helm template` output is applied, nothing stops chart 3 from replacing that install.

Before deploying, he checks the install he names against the earlier versions to learn what it runs. If the tunnel's page shows "This is a beta tunnel", it has to be replaced: he sets up a new install named `mcp-tunnel-3` next to the old one and never changes the old install's chart.